Imagine an on-call engineer who learns that the host running an MCP tunnel's proxy may have been broken into. Before archiving anything or contacting support, the engineer takes the tunnel stack down, and the same priority holds for a possibly exposed tunnel token or TLS keys. On Claude Platform, where MCP tunnels are in research preview, a Helm install is stopped with `helm uninstall mcp-tunnel -n mcp-tunnel`. Routine decommissioning on Docker Compose calls for `docker compose down` alone, whereas the breach case adds a flag: `docker compose down --timeout 0`.